**Code review: a shell script that validates marketplace refs**

The script below calls the Plugins API's Validate Plugin Marketplace Repository endpoint, which checks whether a public GitHub marketplace would synchronize into claude.ai. The API is limited to Claude Enterprise organizations without HIPAA readiness enabled.

```bash
for REF in $(cat refs.txt); do
  curl https://api.anthropic.com/v1/organizations/plugin_marketplaces/validate_repository \
    -H 'Content-Type: application/json' \
    -H 'anthropic-version: 2026-10-21' \
    -H "Authorization: Bearer $ANTHROPIC_API_KEY" \
    -d "{\"repository_url\": \"https://github.com/example-org/example-marketplace\", \"ref\": \"$REF\"}" \
    > /dev/null
done
```

Here `refs.txt` has 25 lines, including `main`, `9fceb02` and `main..release`.

**The request shape is right.** The URL, headers and body fields match a valid call.

**The loop has no pacing.** Validation is capped at 10 requests per minute per organization, and the archive validation endpoint shares that cap. Each call also counts toward the 300 per minute shared by Plugins API `GET` requests. Space the 25 calls out.

**`9fceb02` will not select a commit.** `ref` accepts a branch, whose tip is validated, or a full 40-character SHA. A short SHA is read as a branch name, and if no such branch exists the result is a report with `valid: false`.

**`main..release` returns a 400.** So would an empty value, one over 255 characters, or one with characters beyond ASCII letters, digits, `.`, `_`, `-`, `+` and `/`.

**Consider one call without `ref`.** That reads the branch a synchronization would use, usually the default one; if it is another branch, the report's `ref` names it.

**The output is discarded.** The `BetaPluginMarketplaceValidationReport` is not stored and cannot be fetched later. Write each response to a file and inspect `valid`.